**My serializer used to write `nil` for these fields and now crashes on the first user turn**

*It reads `clear_at` and `output_config` from every beta message. Ruby SDK, freshly moved to v2.*

Those two attributes exist only on `BetaSystemMessageParam` in Ruby SDK v2, the version for Claude API version `2026-10-21`. In earlier versions, calling them on a user or assistant message returned `nil`. Beta messages are now a union of three classes, one per role, and the user and assistant classes don't have the attributes, so the call raises a `NoMethodError`. Change the serializer so that it reads `clear_at` and `output_config` only when the message is a `BetaSystemMessageParam`.